Roughly 8,000 auto-graded assessments, more than 4,000 learners and six Indian states describe how far one system had already reached through Second Chance, an exam preparation program for young women who dropped out of school. Two problems made further scaling difficult. Its grading could be inconsistent, and accuracy could not be measured against curriculum standards in any structured way. The system was the Anytime Testing Machine, created by the education nonprofit Pratham.